Standing apart from generic AI-generated designs is the goal that one Claude marketplace plugin sets for the interfaces it helps produce. Its listing describes those frontends as distinctive and production-grade, and says Claude writes polished code featuring high-impact animations, context-aware visual details, bold aesthetic choices, and typography and color palettes with a distinctive character. These claims come from the listing for Frontend Design.